Some users of an electric-vehicle charging directory ask about three networks, and others want every operator in a country compared. The developer wrote client code that counts the questions and picks a strategy.

With Claude Managed Agents (beta), that rule belongs in the lead agent's `system` prompt. A multiagent lead can spawn threads, each handling one delegated task, or start a workflow run, which handles work with many pieces better than a roster of subagents. The research pattern states the switch in one sentence:

```python
system="... When there are more questions than a few spawns can cover, start a workflow run that gives each to Web researcher."
```

"Web researcher" is the worker agent's `name`. In the Python SDK, the lead's `multiagent` value of type `multiagent_20261001` enables runs on that worker:

```python
"workflows": {"type": "enabled", "predefined_agents": [worker.id],
              "inline_agents": {"type": "disabled"}}
```

The client still creates one session and reads one stream.